A year after her company began sharing Claude Cowork plugins (bundles of skills distributed to teams), an operations admin scrolls through the list and can't say which ones anyone still runs. A few describe processes that have since changed.

Shared plugins can go stale quietly, and the remedy is a review rhythm. Quarterly is a reasonable starting point. At each review she looks at three things: what's installed, what's actually getting used, and what's gone stale. Two actions follow. Plugins that nobody runs get retired. Plugins where people have identified opportunities for improvement get amended. Each shared plugin should have a named owner who decides when to update or retire it and who runs evals (checks against the cases that matter) before publishing any change, so her review findings go to those owners.